A support engineer has changed a user's shell startup files after Claude Desktop reported `[EXEC_NO_INPUT]` (`Commands on <host> get no input`) for an SSH remote session. She wants a quick way to tell whether the server now passes input to commands, without starting a session in the app each time.

One line does it. Run it in a terminal on the device, meaning the computer where Claude Desktop is installed, and replace the user and host with your own:

```bash
echo hi | ssh user@build01.corp.example.com cat
```

The command prints `hi` if commands get input. If `hi` doesn't appear, check that files on the host such as `~/.bashrc` or `~/.zshenv` ask no questions in non-interactive shells. If none asks, the host's administrator needs to let SSH commands receive input.